Reading a Claude Messages API request, you can tell a Skill's origin from the shape of its identifier. A generated string in the style of `skill_01AbCdEfGhIjKlMnOpQrStUv` belongs to a custom Agent Skill, a folder of instructions, scripts, and resources that a developer uploaded. A brief name (`docx`, `pdf`, `pptx`, or `xlsx`) belongs to a Skill that Anthropic pre-built. Both forms go in the same place, the `skill_id` field of an entry in the `container` parameter's `skills` array.